**How does 1M context help with debugging in Claude Code, according to people who use it?**

One customer quoted in Anthropic's announcement of 1M context for Claude Opus 4.6 and Sonnet 4.6 described the problem in concrete terms. Claude Code, they said, "can burn 100K+ tokens searching Datadog, Braintrust, databases, and source code." Compaction, which condenses the session's context, then kicks in, and in their words: "Details vanish. You're debugging in circles." With the 1M-token window, the customer said, "I search, re-search, aggregate edge cases, and propose fixes — all in one window." This is one customer's account of their own workflow, published by Anthropic.